**The `TODO(port)` flag and cautious agents**

The `TODO(port)` comment is how a translating agent, in step 3 of Anthropic's process for code migrations with Claude Code, marks anything it can't execute confidently:

```
// TODO(port): <reason>
```

Flagged items are dealt with in step 4, the compile step. Anthropic's July 16, 2026 article, drawn from migrations that used Claude Fable 5, Claude Opus 4.8, and dynamic workflows, also says agents at this stage can be overly cautious about how much work they do. The fix can be a blunt, emphatic prompt instruction with context that the compiler will catch mistakes in the next step.